Routine questions don't always need reasoning, and Claude's adaptive thinking on Claude Platform can answer them without it while still thinking a moderate amount overall; that behavior belongs to effort `medium`. Thinking as little as possible, with none where speed is the priority, belongs to effort `low`. Arithmetic is the exception to watch. When a prompt wants nothing but a figure, Claude Opus 5.6 at these two levels now and then leaves out steps and gets the result wrong, unless it is told to work the calculation through.